Runway Agent changes more than how long creative work takes, according to Anthropic's case study on Runway. The case study describes time saved as only part of the effect of the Claude-powered agent. A finished piece also costs far less to produce with it, and that lower cost lets teams take on creative work that had been out of reach for them before.